# Worked example: giving a team SSH connections in Claude Desktop

An administrator wants every developer to see a shared development machine in the Claude desktop app's environment selector, and wants Desktop SSH sessions limited to the team's hosts. Two keys in managed settings, the settings an organization deploys, cover both goals:

```json
{
  "sshConfigs": [
    {
      "id": "dev-vm",
      "name": "Dev VM",
      "sshHost": "dev.example.com"
    }
  ],
  "sshHostAllowlist": ["*.example.com"]
}
```

**The connection.** `sshConfigs` is an array of objects. Each object needs `id`, `name`, and `sshHost`, and may add `sshPort` and `sshIdentityFile`. Developers now see `Dev VM` in the selector. They can select it and set their own **Worktree folder** for it, but the app won't let them edit its other fields or delete it. By default, Desktop reads managed connections from one managed source.

**The limit.** `sshHostAllowlist` restricts which hosts an SSH session can reach. It is a managed-only key that the Desktop app reads and the Claude Code CLI doesn't. Without it any host is allowed, except with a third-party provider, where SSH sessions are off by default. An empty array turns SSH sessions off.

**Checking the pattern.** Matching is case-insensitive. `*.example.com` covers `example.com` and every subdomain, so `dev.example.com` passes. A lone `*` would match any host. Any other entry, such as `bastion.example.com`, must exactly match the hostname after `~/.ssh/config` resolution.

**Jump hosts.** On Claude Desktop v3.1623.0 or later, a jump host that the session passes through has to match a pattern as well. A jump host named `bastion.example.com` matches `*.example.com`, while one in another domain needs its own entry.